**Given a classic claude.ai project ID, can I compute or look up the ID of the project it was upgraded to?**

No field links the two IDs, so you have to collect the upgraded project's ID separately. The quickest way is its claude.ai URL: copy what follows `/project/`, stopping before any question mark.

```text
.../project/<upgraded project ID>?...
```

For many projects, use a bulk route: the spend Export CSV in claude.ai, `GET /v1/organizations/analytics/projects` in the Claude Enterprise Analytics API, or List projects in the Compliance API. The last needs `read:compliance_user_data`, which reads every chat, file, and project, so keep it off your tagging key. Use the upgraded ID with the project tag endpoints (beta, `ce-project-tags-2026-10-09`) to tag new work.